It's payroll day at a restaurant, a dozen questions have come up across five employees, and the owner would like one summary he can approve with a single yes.

The payroll-prep skill in Anthropic's Small Business plugin tells Claude to ask about each flag separately and record the answer. Its reason is that batching flags into one confirmation defeats the purpose, because the owner will skim.

The skill does organize the list. Flags are grouped by person, not by flag type, since an owner thinks "what is going on with Marcus," not "show me all the missed punches." People are then ordered by the size of the open question: unknown hours first, large dollar variances next, and everything else after that. A cook with a missing clock-out would therefore come up before a server whose pay merely rose sharply.